**Q: We set up connector credentials through our identity provider. How can I see how many people use those instead of signing in to the connector themselves?**

Compare two fields from the Claude API's Get Connector Usage endpoint (`GET /v1/organizations/analytics/connectors`, Claude Enterprise plan, `read:analytics` scope). `managed_auth_distinct_user_count` counts distinct users whose connector use ran on Enterprise Managed Auth, meaning an organization-managed credential provisioned through the organization's identity provider. The value is read from the token record that each request used.

`individual_auth_distinct_user_count` is the companion bucket: distinct users whose use ran on their own individual credential, connected through their own consent flow. It follows the same measurement, attribution and null rules as the managed field, so both are null for days before 2026-07-01 or when managed-auth reporting is not enabled.